Spans delivered from Claude API `/v1/messages` activity end up with a service of the customer's choosing, outside Anthropic, where that service's retention and access controls govern them. Those created by the SDK travel straight from the customer's environment to the exporter. Each span inherits zero data retention (ZDR) eligibility from whichever feature produced it. This is OpenTelemetry export, which qualifies for Legacy ZDR and EFS ZDR (Enterprise Frontier Safeguards, in beta) but not HIPAA readiness, though exporting metadata is open to HIPAA organizations.